**Keeping query vectors and the Atlas index the same size**

One condition ties the embedding step to the database in the Claude Cookbook's retrieval-augmented generation tutorial for Claude and MongoDB (March 2024): the vector made from the user's query must have as many dimensions as the vector search index on MongoDB Atlas was defined with. Query vectors there come from the VoyageAI model `voyage-large-2`, and the index is set to 1536. That value is entered in the Atlas JSON editor under the key `numDimensions`:

```json
"numDimensions": 1536
```